**Going from coordinates to forecast periods in a C# MCP server**

Turning a latitude and longitude into a forecast takes a lookup and then a second fetch in the C# weather server of the Model Context Protocol (MCP) tutorial. The lookup goes to the National Weather Service path `/points/{latitude},{longitude}` and yields a forecast URL under `properties.forecast`. Should that value be missing, the code throws an exception beginning "No forecast URL provided by". Otherwise the URL is requested and its `properties.periods` array is enumerated. Both steps live in the `GetForecast` tool, whose second step uses the project's JSON-fetching helper `ReadJsonDocumentAsync`:

```csharp
using var forecastDocument = await client.ReadJsonDocumentAsync(forecastUrl);
var periods = forecastDocument.RootElement.GetProperty("properties").GetProperty("periods").EnumerateArray();
```